Refusals and fallback on Claude Platform carry no fee of their own. A refusal is a request that a Claude model declines, and fallback means retrying that request on another model. When a refusal is billed, its cost is calculated like that of any other request, using the model prices of whichever model ran it. The same billing rules hold on every platform, so a developer doesn't need a different refusal cost formula for each cloud provider.